**Where do I run the switch to a CA that setup added? Any tooling needed? Claude Enterprise MCP tunnel.**

You need OpenSSL 3. The location depends on how the tunnel is deployed: with Helm you work in the cluster, and with Docker Compose you work on the first host, from the install's deployment directory. Any Compose hosts you added get a copy of the new certificate afterward. This switch is the repair for an install that used to work but lost its stored certificate authority (CA), so that setup added a new one. Argo CD and `kubectl apply` deployments follow the Helm instructions where their tool has none of its own. Research preview tunnels need release 3.0.0 or later for this procedure.